### Connectors, IP allowlist and Claude Tag Bundle endpoints in PHP SDK 1.19.0

Connectors, Connector Requests and Connector Request Blocks were added to the Admin API in version 1.19.0 of the Anthropic PHP SDK, dated 2026-12-09. Two other groups of administrative additions shipped in that version. The SDK gained support for reading the IP allowlist and for replacing it, and it gained endpoints for the repositories and plugins of Claude Tag Bundles. PHP code using any of these needs anthropic-sdk-php 1.19.0 or newer.